**Does the Apify plugin for Claude reach key-value stores too? I think I saw tools for that.**

It does. Apify's Claude marketplace listing includes four key-value store tools, and each name starts with `get-key-value-store`. The bare `get-key-value-store` is one of them. The remaining three add a suffix: `get-key-value-store-keys`, `get-key-value-store-list` and `get-key-value-store-record`. Read by name, the set addresses a store, its keys, a list of stores and an individual record. These four sit in the Apify plugin's tool list next to a separate group of dataset tools such as `get-dataset-items`.